# Code review: a shell script for skill usage

**Submitted change.** The script pulls per-skill usage from the Claude API's Get Skill Usage endpoint for a Claude Enterprise organization and saves it for a report.

```bash
curl https://api.anthropic.com/v1/organizations/analytics/skills \
    -H 'Authorization: Bearer $ANTHROPIC_API_KEY' > skills.json
```

**Comment 1: quoting.** Single quotes stop the shell from expanding `$ANTHROPIC_API_KEY`, so the literal variable name is sent. A bearer token in the `Authorization` header matches the documented example, but the header needs double quotes. The key must also have the `read:analytics` scope.

**Comment 2: version header.** The minimal example call has two headers, and this script sends one. Add `anthropic-version` with the value `2026-10-21`. That minimal call uses no query parameters, so none need to be added.

```bash
curl https://api.anthropic.com/v1/organizations/analytics/skills \
    -H 'anthropic-version: 2026-10-21' \
    -H "Authorization: Bearer $ANTHROPIC_API_KEY" > skills.json
```

**Comment 3: column types.** The report's table definition declares every metric column as numeric. That fits `distinct_user_count`, `enable_count` and `invocation_count`, which are numbers at the top level of each row. It does not fit `attributed_list_price`, `estimated_overage_spend` or `currency`, because the example response gives all three as quoted strings:

```json
{
  "attributed_list_price": "attributed_list_price",
  "currency": "currency",
  "distinct_user_count": 0,
  "enable_count": 0,
  "estimated_overage_spend": "estimated_overage_spend",
  "invocation_count": 0
}
```

Load those three fields as strings.

**Comment 4: pagination.** The script saves one response and stops. The rows are in the `data` array, and the sibling field `next_page` must be checked, since only a null value means that no results remain.